"Self-referential," in the Ralph Loop plugin for Claude Code, describes how Claude sees its own previous work in the files and the git history. The term does not mean that Claude's output is fed back as input, and it does not mean that Claude talks to itself. The prompt is repeated unchanged, the work persists in files, and every iteration can see earlier attempts and build incrementally toward the goal.